**What a tool's `output_schema` communicates**

The `output_schema` of a Model Context Protocol (MCP) tool tells clients what shape of data to expect from that tool. Each `description` placed inside it explains one field to whoever reads the schema. In this shortened example for the Ruby MCP SDK, taken from a weather alerts tool, the schema announces a list called `alerts` and explains what `severity` means:

```ruby
output_schema(
  properties: {
    alerts: {
      type: "array",
      description: "Active alerts, empty if there are none",
      items: {
        type: "object",
        properties: {
          severity: { type: "string", description: "How severe the event is" }
        }
      }
    }
  },
  required: ["alerts"]
)
```